`anthropic-version` is a request header of the Claude API's Create Workspace Member endpoint, the POST call that adds a user to a Workspace. The header's value is a string, and the header is optional for this endpoint. The curl example for Create Workspace Member includes it with the value `2026-10-21`:

```bash
-H 'anthropic-version: 2026-10-21'
```